Kenji, a graduate student, wrote a small program to send a bot into his lab's Zoom meeting. It compiles and starts, then sits forever: the bot never appears, and none of his status handlers print anything.

One cause of this symptom is a missing event loop. The Zoom plugin's `meeting-sdk/linux` skill explains that callbacks in the Zoom Meeting SDK for Linux execute via the GLib event loop. Without a GLib main loop, callbacks never fire and the join hangs indefinitely. The bot needs to include `<glib.h>`, create a loop and run it:

```cpp
#include <glib.h>

GMainLoop* loop = g_main_loop_new(NULL, FALSE);
g_timeout_add_seconds(10, check_meeting_status, NULL);
g_main_loop_run(loop);
```

The call to `g_main_loop_run(loop)` blocks until the loop quits. The `g_timeout_add_seconds` line adds a periodic task; in this example `check_meeting_status` is scheduled with a 10-second interval.